**Proxy log messages and the step each points to**

`mcp-proxy` log messages place a failed Claude Enterprise MCP tunnel request at a specific step. `tls handshake failed` and `refused inner TLS handshake` both mean Anthropic and the proxy couldn't complete TLS. Proxy errors, a group covering `421` and redirects, belong to the later step where the proxy routes to your MCP server. When neither log has any entry for the request, do the organization, certificate, and route checks from the case "Adding the connector fails, or no tools appear". Research preview tunnels need release 3.0.0 or later.